An asthma trial will enroll both adolescents and adults. Some rules for joining apply to everyone, others to only one age group, and the principal investigator's first draft mixes them in a single long list.

The NIH/FDA protocol template supplied with the clinical-trial-protocol skill in Anthropic's anthropics/healthcare repository sets an order for this case. When a trial has more than one study population, the protocol should define the common inclusion and exclusion criteria, followed by the specific inclusion and exclusion criteria for each subpopulation. Inclusion criteria are what a person must satisfy to enter, and exclusion criteria make a person ineligible. The investigator reorganizes the draft so the shared criteria come first, with a set of criteria for adolescents and another for adults after them.